The social-content-engine skill, found in Anthropic's small-business plugin, restricts scarcity wording in posts built from Shopify products. It tells Claude never to write "limited stock" or "almost gone" unless the inventory number supports it. The skill lists this among its price and claim rules, and the inventory field it reads from Shopify is `variants[].inventory_quantity`.